**An error handler that only says "Bad request"**

Staff at a ski resort use an app whose agent compares a season of lift maintenance logs. While a comparison is underway, some admin actions fail, and the developer's catch-all handler shows only "Bad request."

The app uses Claude Managed Agents (beta, header `managed-agents-2026-04-01`), where the comparison is a workflow run: one execution of a program that the agent wrote to run many agents. The handler should read `error.details.error_code`. On a 400, `"workflow_run_open"` means that a run hasn't ended. Three requests can produce it:

- **Updating the session's `agent`:** refused while any run is open.
- **Archiving one of an open run's threads:** refused unless the server has already archived that thread.
- **Archiving or deleting the session:** might be refused, or might succeed.

With that code, the app can tell staff that background work is still open.